**429 `enforced_spend_limit_reached`: should the customer raise their cap?**

*We bill customers through Claude Platform linked billing (beta) and started getting this 429. I was about to ask the customer to raise the spend cap they set for our app, or just resend it on our own bill.*

Neither will work. This code is about your own organization: it has reached the monthly spend cap of your usage tier. The customer's spend cap for your app isn't involved, so nothing on their side clears it. Resending doesn't help either, even when you switch the request to one that you pay for. You have two ways out: request a higher monthly spend cap for your organization, or wait until the next month begins (UTC).